**We're moving from an old API module to a new one. Can a Claude Code slash command take both files and look at them side by side?**

The file comparison pattern in the command-development skill of Anthropic's plugin-dev plugin fits this job, since it is meant for diff analysis and migration planning. The pattern is one line:

```markdown
Compare @$1 with @$2...
```

`$1` and `$2` are the first and second arguments you supply, and the `@` prefix makes each one a file reference. The pattern as shown has no frontmatter. A fuller version is the skill's `/compare-files` example, which adds `argument-hint: [file1] [file2]` and is invoked as `/compare-files src/old-api.ts src/new-api.ts`.